**The Deepgram notebook's system prompt: what to avoid and what to favor**

The `system` parameter in the Claude Cookbook's Deepgram notebook (April 10, 2024) closes with two directions about question style for `claude-opus-5-5`. The first rules out yes/no questions and questions whose answers are obvious. The second steers toward questions that invite reflection, self-assessment, and specific examples or anecdotes. In the Anthropic Python SDK call, the final sentences read:

```python
system="... Avoid yes/no questions or those with obvious answers. Instead, focus on questions that encourage reflection, self-assessment, and the sharing of specific examples or anecdotes."
```